The thread helper's record of a conversation is temporary. This SDK object, which builds requests for message threads (beta, Claude Messages API), keeps the full conversation in memory for as long as the object exists and writes it to no other place. When the helper is gone, its copy is gone as well. An application whose conversations must last beyond the current process has to store the messages itself.